**I'm guessing MCP support was part of why Zencoder's Claude Code SDK integration went smoothly. True?**

True. Anthropic's Zencoder case study says the Claude Code SDK's industry-standard patterns made integration natural and straightforward, and it singles out support for MCP (Model Context Protocol), which Zencoder had already adopted. A second factor was the SDK's "clean, well-documented APIs." According to the case study, those let Zencoder's team skip integration challenges and go straight to building features for its agent platform.